A podcast network is ending a producer's contract on Friday, and the developer must pick the step that stops her from getting back into Claude Enterprise (claude.ai). The Admin API's beta sign-out endpoint won't do it, since a signed-out member can sign in again right away.

Two measures keep a person out. The first is removal with `DELETE /v1/organizations/users/{user_id}` and a `write:members` key. The second, available if the organization requires single sign-on, is disabling her account in the identity provider. That stops new sign-ins but leaves her in the member list.

Removal has a gap: if her identity provider account stays active, automatic provisioning can add her back at her next sign-in. The checklist should therefore cover the identity provider account too. If the identity provider manages membership (SCIM), the API removal returns 400 and she can be removed only there.